**Same C# code, two results: my thinking token budget is accepted by Opus 4.6 and rejected with a 400 by Opus 4.7. Is that an SDK bug?**

No, the two Claude models differ. `new ThinkingConfigEnabled { BudgetTokens = N }` is deprecated on Opus 4.6 and Sonnet 4.6, and it is removed on Opus 4.7+, Sonnet 5+ and Fable / Mythos 5/5.1/5.2. Any model in the removed group returns a 400 when it receives a budget.

One fix covers every model named here: switch to adaptive thinking, where Claude chooses when and how much to think. In the Anthropic C# SDK that is `ThinkingConfigAdaptive`:

```csharp
Thinking = new ThinkingConfigAdaptive { Display = Display.Summarized },
```

Make the change on your Opus 4.6 path as well, since the budget mode is deprecated there.